**`publishNotReadyAddresses` on the Agent Proxy's Service**

`publishNotReadyAddresses` is a field on the Kubernetes Service in front of Claude Code's self-hosted Agent Proxy (public beta). Its value depends on the replica count when the pod uses `/readyz` as its readiness probe: set it to `true` for one replica, and omit it for several. The single-replica example Service spec includes it:

```yaml
spec:
  type: ClusterIP
  publishNotReadyAddresses: true
  selector:
    app: agent-proxy
  ports:
    - port: 8443
```